**Auditing tool output in a Claude Agent SDK agent**

Reviewing what a tool produced, or setting off a side effect once a tool is done, requires code that runs after the tool has returned. In the Claude Agent SDK, that code belongs in a hook, which is a callback that the SDK invokes at a particular step of the agent loop. The event for the moment following a tool's return is named `PostToolUse`. It works whether the agent is written with the Python package or the TypeScript one.